**Q: How can I stop Claude Desktop from passing along the time zone, either just for me or across the whole company?**

Both options exist in Claude Desktop on third-party platforms (3P) 20.10192.0 or later.

- **One user**: turn off the **Location metadata** switch in **Settings > Privacy**.
- **Everyone**: an administrator sets `locationMetadataEnabled` to `false`. Users then see the switch off and can't turn it on.

Administrators should update devices before adding the key, since an earlier version doesn't recognize it. Two limits remain with the switch off: Code sessions on an SSH host that the user started before the change still get the time zone, and in a task or Code session on the user's computer, Claude can read it from that computer's clock.